Ana, a backend developer, notices that the skills supplied by an MCP server in her project have vanished from Claude Code, yet the skills from one of her claude.ai connectors are still there. Her company recently deployed this in `managed-settings.json`:

```json
{
  "strictPluginOnlyCustomization": ["skills"]
}
```

The policy explains both observations. The `"skills"` lock of the managed setting `strictPluginOnlyCustomization` reaches beyond skill folders on disk. It also blocks skills that arrive from MCP servers added by users, by projects, or through the `--mcp-config` flag. Moving the server from the project to her own user configuration, or passing it with `--mcp-config`, would not bring those skills back. Skills from claude.ai connectors are treated differently: they still load while the lock is on.